The Middesk plugin for Claude is made up of three parts. One is a connector named Middesk, which connects to `mcp.middesk.com`, the address of Middesk's hosted MCP server. The other two are components called `lookup` and `verify`: the first finds and reports on businesses in the user's Middesk account, and the second runs a Middesk verification end to end.